# Design note: what the other company can reach through Claude Tag

When Claude Tag answers in a Slack Connect channel, a Slack channel shared with another company, it works for that company's people as well as yours. Two things determine what they can reach: bundles and notes.

## Bundles

A bundle carries connectors and repositories that Claude can use. How it was attached decides whether it applies.

| Attachment | Applies in a Slack Connect channel? |
| - | - |
| Directly on the channel | Yes, unless set to apply only in channels with guests |
| Inherited from the workspace or the **Slack** page | No |
| By a channel rule | No |
| Specifically for Slack Connect channels | Yes, as the exception to the two rows above |

For a direct attachment, timing and author make no difference. A bundle attached before the channel was shared counts just like one attached afterward, by anyone. Once a bundle applies, Claude can use its connectors and repositories for anyone it answers, the other company included.

## Notes

Claude's memory there is limited to the channel's own notes. Anyone it answers can ask it to read or change them, and that includes the other company's people. Workspace notes can be neither read nor saved from the channel.

## Consequence for admins

Assume that the other company has the channel's instructions, notes, connectors and repositories at its disposal. Do a review before turning Claude on in such a channel, and also before sharing a channel where Claude is already on. On the channel's page under **Claude's access > Channels**, inspect the bundles and remove the channel from any that shouldn't be used there. Then check the channel's memory files.